**Is Claude on Android, or only on iPhone?**

*A friend showed me Claude running on her iPhone, and I assumed it was one of those iPhone-only apps. I switched to an Android phone last month. Am I out of luck, or is there something for me too?*

You're not out of luck. Claude isn't limited to the iPhone: Anthropic offers Claude mobile apps for two platforms, iOS and Android. What your friend showed you is Claude for iOS, and the one that matches your new phone is Claude for Android. Either one lets you take Claude with you on a mobile device.

If you need help, the Claude Help Center has a "Claude Mobile apps" collection, with a group of articles for Claude for Android, another for Claude for iOS, and a General group.